A logistics coordinator keeps noticing that her weekly update to the warehouse managers takes most of a morning, even though the message itself is only a few paragraphs long. She wonders whether she is simply slow at writing.

Anthropic's Claude Cowork product guide points to a different cause. It argues that gathering context takes up much of the working day, and it gives three illustrations. A weekly update takes ninety minutes, and eighty of them go to finding things. Preparing for a meeting means opening the invite, the last three docs the attendees touched, and the Slack channel where the project lives. Catching up after a day off becomes a half-day project. In the guide's words, "None of this is the work you were hired to do, but it's where the day goes." On that reading, most of the coordinator's morning goes to searching, and only a small part to writing.